Priya runs a two-person startup that builds an invoice-sorting automation tool. She has heard that Anthropic released a way for her users to pay for their own model usage without pasting secret credentials into her app, and she wants to know when it arrived and how mature it is before she plans a sprint around it.

The feature is linked billing on the Claude Platform. Anthropic introduced it on November 17, 2026, and it launched in beta. It is aimed at third-party platforms like hers, which offer Claude to their own end customers. Priya can note two things in her planning document: the date it became available, November 17, 2026, and its beta status at launch. To add support, she would create an app in Console and follow the steps in the docs.